Customer data can leave an organization through two legitimate tools, neither of which would expose it alone: an AI agent is tricked into pairing a secure internal CRM (customer relationship management) tool with an external email tool. Host-centric monitoring finds no malware, since the binaries are trusted and the credentials are valid, so the misuse escapes detection. Anthropic's "Zero Trust for AI Agents" guide calls such harmful sequences of legitimate tools a tool chaining attack.